**`BetaToolRunner.pushMessages()` (Anthropic TypeScript SDK)**

`pushMessages()` is a method of `BetaToolRunner`, the object returned by `anthropic.beta.messages.toolRunner()` that carries a conversation with Claude and executes the tools you supply. The method adds messages to the runner's conversation history. Each message is its own argument with a `role` and `content`, so one call can add a single message or several.

```ts
runner.pushMessages(
  { role: 'user', content: 'Please also consider this information...' },
  { role: 'assistant', content: 'I understand, let me factor that in.' },
);
```